An engineer building a code-review bot raised the effort level from `medium` to `high` to get more careful reviews. He kept the small output cap he had chosen months earlier, and now responses keep running right up to it.

This follows from how adaptive thinking works on the Claude API. Claude decides for each request how much to reason, and the effort setting controls how often and how deeply it does so. At `high` effort and above, which includes `xhigh` and `max`, Claude is more likely to use all of `max_tokens`. At `max`, nothing but `max_tokens` limits how long the thinking runs.

The remedy is to leave room in the output limit by raising `max_tokens` along with effort. Watching `output_tokens` and `output_tokens_details.thinking_tokens` in the response's `usage` shows how much real reviews consume.